**The `id` field of `BetaTunnelToken`**

In the Claude API's Tunnels API, the `id` field of a `BetaTunnelToken` object is a string that serves as a stable identifier for the current connector token value. It changes when the token is rotated. `BetaTunnelToken` is what `POST /v1/tunnels/{tunnel_id}/reveal_token` returns, and the token itself sits in a separate field, `tunnel_token`. The Tunnels API is in research preview, requires the header `anthropic-beta: mcp-tunnels-2026-06-22`, and may change without a deprecation period.